**Q: I'm rolling Claude Code out to our whole engineering org. Everyone needs the same environment variables and the same rules about what Claude Code may do. How do people usually handle that?**

Treat the two needs separately. For environment variables, create wrapper scripts that set the variables before running Claude Code. For permissions, use `.claude/settings.json` files containing allow and deny lists.

One warning applies to those lists: wildcard patterns (`*`) don't always match the way you expect. Test your permissions thoroughly instead of assuming that a pattern covers what it appears to cover. Enterprise teams often add a third piece as well, injecting standardized Claude.md files to keep Claude Code configurations consistent across the organization.